**Does `"client"` mean the tool runs on the user's machine?**

*Terse answer welcome. Looking at `tool_info.type` in Inference hooks.*

Not by definition. `"client"` is the catch-all: it applies to any tool that fits none of the other values, and usually that is a tool run by the application calling Claude.

Tools that run on Anthropic's side get one of two other values. With `"platform"`, the Claude API executes the tool in the course of serving the request. With `"application"`, Anthropic runs the tool as part of the application that made the request. The remaining value, `"third_party"`, covers tools on a server Anthropic knows of. You'll find `tool_info` on each `tool_use` block of a tool call frame, which Inference hooks send to a Claude Enterprise organization's AI security server.